**Q: I was browsing Anthropic's knowledge-work-plugins repo on GitHub and saw a Zoom folder under partner-built. What is it for, and does it help with cobrowsing?**

That folder holds the Zoom plugin, a Claude plugin for planning, building and debugging Zoom integrations. Its README says it helps choose the right Zoom surface, shape implementations, debug failures and route into the right Zoom references.

Cobrowsing is covered by the plugin's `cobrowse-sdk` skill. That skill includes a get-started guide, `skills/cobrowse-sdk/get-started.md`, which takes a developer from obtaining credentials to a first Zoom Cobrowse SDK session. The session it sets up is customer-initiated, which the guide calls the most common pattern. Along the way it covers SDK credentials, JSON Web Token generation and loading the customer SDK.